**Getting Claude Code to read artifact comments on request**

*Reviewers left notes on my Claude Code artifact. What do I type so Claude picks them up?*

Paste the URL of the artifact (the web page your session published to claude.ai) into Claude Code and say what you want done with the comments:

```text
Read the comments on https://claude.ai/code/artifact/5fbea6f3-... and make the changes the commenters ask for.
```

Two version conditions apply. Reading artifact comments takes Claude Code v2.1.221 or later. On versions before v2.1.326, feature-flag fetching must also be turned on, or Claude can't read comments or watch for them. If you're on one of those older versions and the request isn't working, check whether feature-flag fetching is off.